**`client.messages.batches.create(...)` versus `client.messages.create(...)`**

In Python, `client.messages.batches.create(...)` submits requests to Claude through the Batch API and is meant for work no one waits on. `client.messages.create(...)` makes a standard request and is for cases where someone does wait. An eval pipeline uses both. The full suite of test cases goes through the batch call. Only the smoke eval, the small subset run on each pull request, stays on the standard call, because a merge depends on its result.